**Q: My judge prompt labels one answer as the "reference" so the model has context. Harmless?**

Not according to the audit checklist in Anthropic's eval-audit-and-sweep skill (`references/audit.md`, cwc-workshops repository). It calls this problem label deference: LLM judges, meaning models used to grade responses, defer to whatever is framed as authoritative, regardless of quality. The checklist therefore asks Claude to confirm that the judge is not told which response is the "reference," "baseline," or "human" answer. In your prompt, that means presenting the responses without those labels, so the judge is not handed a cue about which one is supposed to be authoritative.